To take API usage or spending figures out of the Claude Console for analysis, a report, or record keeping, a Developer, Billing, or Admin user sets the filters and downloads the data as a CSV file. Usage data comes from platform.claude.com/usage and cost data from platform.claude.com/cost. The control that starts the download on each of these pages, Usage and Cost, is the export button.